**Tilting a message by up to three degrees**

Messages in the Code tab of the Claude Desktop app can lean as much as three degrees in either direction when a Claude Code mod (v2.1.329 or later) styles them. Of the five `style` keys, only `UserMessage` and `AssistantMessage` accept the tilt; `Text`, `Heading`, and `ToolUse` don't. The property is `rotate`, with a range of `-3` to `3`, as this JavaScript shows:

```javascript
await $.theme.set({ style: { AssistantMessage: { rotate: -1 } } })
```